**The `write:rbac_groups` scope**

`write:rbac_groups` is the Enterprise Admin API key scope that lets the Admin API change groups in a Claude Enterprise (claude.ai) organization. A key that holds it can create a group, rename a group, and delete a group. It can also add members to a group and remove them. The scope matches the group `POST` and `DELETE` endpoints. Groups provisioned by an identity provider (`source_type: "scim"`) remain outside what the API can change.